**Beginner question: may the final item in `messages` have the assistant role when I call Claude Sonnet 5.6?**

It may not. Writing the opening of the model's reply yourself in a last assistant turn is called prefill, and Claude Sonnet 5.6 rejects it on the Messages API with a 400 error:

```text
This model does not support assistant message prefill. The conversation must end with a user message.
```

Make the last message a user message. If you borrowed the pattern from code written for Claude Sonnet 4.5, Claude Sonnet 4 or Claude Haiku 4.5, that code breaks after the switch to `claude-sonnet-5-6`. The fix depends on the prefill's job: for example, structured outputs control the format, and a system prompt request for a direct answer removes preambles.